Olu, a technical writer at a consulting firm, is drafting a reference card for the MuleSoft plugin for Claude. He has grouped the tools whose names mention policy, control, governance, cost or monitoring, and he wants to be sure he records the ones left over.

The MuleSoft listing in the Claude marketplace names six further tools for the MuleSoft MCP (Model Context Protocol) server:

```
create_scanner
create_omni_gateway
fetch_services
fetch_service_facets
get_business_group
get_mcp_server_state
```

They fall into pairs by verb. Two begin with `create`, for a scanner and an omni gateway. Two begin with `fetch`, for services and service facets. Two begin with `get`, for a business group and MCP server state. The listing prints these identifiers without parameters or descriptions, so Olu copies the names exactly and adds no usage details of his own.